Marcus administers the servers of a small architecture firm. A colleague wants an internal tool to hear about Zoom meetings, and Marcus needs to know who opens the connection: the firm's machine or Zoom.

The answer depends on the delivery method, according to the `setup-zoom-websockets` skill in the partner-built Zoom plugin for Claude, part of Anthropic's knowledge-work-plugins repository. Zoom WebSockets follow a pull model, which the skill glosses as "you connect to Zoom". The connection is direct and no endpoint is exposed. Zoom webhooks follow a push model, glossed as "Zoom connects to you", and they require endpoint validation and IP whitelisting. If the tool uses webhooks, Marcus has an endpoint to validate and IP whitelisting to handle. If it uses WebSockets, the firm's tool makes the connection to Zoom and has no exposed endpoint.